**Which login method should my GitHub Actions workflow use for the MCP Registry? I figured I'd need a personal access token.**

A personal access token (PAT) is one option, but OIDC authentication is the recommended one. With OIDC, the login command for the `mcp-publisher` tool takes no token argument. The job does need the `id-token: write` permission, which OIDC authentication requires, alongside `contents: read`:

```yaml
jobs:
  publish:
    runs-on: ubuntu-latest
    permissions:
      id-token: write # Required for OIDC authentication
      contents: read
```

After downloading and verifying `mcp-publisher`, add the login step:

```yaml
- name: Authenticate to MCP Registry
  run: ./mcp-publisher login github-oidc
```

Publishing with `./mcp-publisher publish` follows. The MCP Registry is currently in preview.